The Founder's Playbook from Anthropic separates ordinary technical debt from AI technical debt at the MVP (minimum viable product) stage. Some debt is appropriate then, the guide says, on the understanding that it must be managed before scaling; it builds gradually and can be cleared over time or in a dedicated sprint. AI technical debt compounds. When specs and architectural constraints are not written somewhere the AI can read, each session re-derives foundational decisions from scratch and those decisions drift. The result is a codebase with no coherent mental model behind it, a problem that tends to surface late.